**Agentic coding tools and onboarding**

Agentic coding tools are AI systems that act as autonomous coding agents, and one use that Anthropic's guide on scaling agentic coding lists for them is accelerating onboarding. According to the guide, new engineers can explore and understand complex codebases by simply asking questions. It names three subjects for those questions: architecture, dependencies, and implementation details.